**Worked Example: Following Up on a Sales Call with Attio and Claude**

Consider a salesperson who has finished a call with a prospect and who uses the Attio integration from the Claude marketplace, which connects Claude to an Attio CRM (customer relationship management system). Each step below pairs part of the follow-up with the tools whose names match it.

**Step 1: Review the call.** According to Attio's marketplace listing, the integration offers meeting intelligence, meaning searching call recordings, accessing transcripts and surfacing key insights. The call and meeting tools are `search-meetings`, `search-call-recordings-by-metadata` and `get-call-recording`.

**Step 2: Check earlier contact.** The listing says users can track engagement history from Claude. Past correspondence falls under three email tools: `search-emails-by-metadata`, `semantic-search-emails` and `get-email-content`. Earlier notes fall under `search-notes-by-metadata`, `semantic-search-notes` and `get-note-body`.

**Step 3: Write up the conversation.** Logging notes from calls and meetings is another capability that the listing describes. The fourth note tool, `create-note`, matches this step.

**Step 4: Schedule the next action.** The listing states that follow-up tasks can be created with deadlines. The salesperson asks Claude for such a task, which corresponds to `create-task`. The other two task tools are `list-tasks` and `update-task`.

Across the four steps, the example touches 13 tools: three for calls and meetings, three for emails, four for notes and three for tasks.